Why do newer versions of Claude's web tools lack default eligibility for Zero Data Retention (ZDR)? Starting with the `_20260209` versions, web search and web fetch pass search results through filters that are applied by code execution running inside the API. That hidden reliance on code execution is the cause. The capability responsible is called dynamic filtering, and it stays on unless the tool definition disables it.